A developer building a warehouse assistant wants Claude to look up stock counts, and she also wants her own code to choose which database replica serves each lookup and how failures get reported. She is unsure whether to write the plumbing herself.

On the Claude API, a response that calls client tools (tools that your application executes) contains `tool_use` blocks. Your code runs each requested tool and returns a `tool_result` block for it, reporting errors the same way. There are two routes. Writing that handling by hand is the right choice when you need custom control over tool execution, as this developer does. When you have no such need, the SDK's tool runner is the simpler fit, because it executes the tools and sends their results back to Claude for you.